**Removing a Console API key from cloud sessions**

A Claude Console API key can linger in several places after you move its program out of Claude Code cloud sessions. Remove it from each one so that sessions stop using it:

* The cloud environment's variables and its setup script, which runs before Claude starts working. For a shared environment, ask an Owner.
* The prompts of your cloud scheduled tasks
* The `.env` files and repositories that sessions use